Retired librarian Hye-jin is arranging lodging for her walking club's spring outing. She wants two kinds of information before committing the group's money: current facts about each hotel, and honest impressions from people who have stayed there. She asks her nephew what the hotel add-on he mentioned for Claude is actually for.

He points her to the Tripadvisor plugin, whose marketplace listing states its purpose directly: "This tool's primary function is to ground accommodation planning in factual, real-time data along with opinions from other travelers." That description is the listing's own claim, and it names both things Hye-jin wants. The plugin's functions retrieve hotel details, availability and pricing, and they also retrieve reviews and review ratings. She can add it with the "Add to Claude" link at claude.com/marketplace/plugins/tripadvisor.